When an advisor using Claude Cowork needs a written record of the reasoning behind a portfolio rebalance, and needs that record marked as a draft for the advisor to review, Anthropic's Claude for Financial Advisors plugin supplies a template for it. The header's "Prepared by" entry is set to "Claude draft — for advisor review". That template is the Rebalance Rationale Memo, shipped with the `portfolio-rebalance-review` skill as `skills/portfolio-rebalance-review/templates/rebalance-rationale-memo.md`, part of the plugin's set of ready-to-run workflows.